`applyFlagSettings()` in the TypeScript Agent SDK changes many settings on a running session in streaming input mode, but the system prompt options are not among them. Those options are resolved once, at startup. Passing new values mid-session has no effect: the call succeeds, yet the running session keeps its original value. To use different system prompt options, start a new session.